`GET /v1/sessions/{id}/events/stream`, the Server-Sent Events (SSE) endpoint of a Claude Managed Agents session, delivers live events only and has no replay. Each connection begins at the moment it opens. When an httpx read timeout or a network blip cuts the connection, the replacement connection carries just the events emitted after it was established. Whatever the session emitted while the client was disconnected is lost from the stream and is not resent on it.